"Advancing finance with Claude Opus 4.6" is an article that Anthropic published on February 5, 2026. It presented Claude Opus 4.6 as a step forward in AI for finance and claimed that the model was substantially better than others in the market in three areas: financial reasoning, multitasking, and maintaining focus over longer multi-step tasks. Anthropic also said the model could help professionals make decisions based on accurate information and clear analysis.